Once a quarter, the CTO of a company selling bike-repair booking software reviews the team's Claude Platform organization and never remembers the steps. She holds the admin role and has the latest `ant` CLI, both of which are needed.

The commands change environment variables, so she runs them in a shell kept for administration:

```bash
ant profile list
unset ANTHROPIC_API_KEY
ant auth login --profile admin --admin
export ANTHROPIC_AUTH_TOKEN=$(ant auth print-credentials \
  --profile admin --access-token)
```

The first line shows the active profile with an asterisk, which she notes for switching back later. The key is unset because the CLI and SDK would otherwise use it and not the token. `--admin` adds the `org:admin` scope to the scopes a sign-in already requests. The sign-in also makes `admin` the active profile in her other shells. Organization webhooks require a different way of signing in.